**What happened when a research agent's context passed 330K tokens**

After its first batch of four file reads, the agent in a Claude Cookbook demo (March 20, 2026) held about 167K tokens and nothing was edited, because both triggers sat above that size. The second batch took context beyond roughly 330K. At that point the oldest file reads were removed, which is the job of tool-result clearing (`clear_tool_uses_20250919`), and what was left became a summary of about 2,839 tokens, which is the job of compaction (`compact_20260112`). Both edits ran with Claude API betas enabled. From start to finish the agent also used the memory tool, viewing `/memories` on turn 1 and writing notes there for later sessions.